**High effort, but the user still needs status notes**

A developer runs a dependency-upgrade agent on Claude Opus 5.5 at higher effort and wants to keep that setting, yet the notes between tool calls have become scarce. That drop is expected behavior at higher effort, and lengthy tool-call chains cause it too. These notes are progress updates, in beta on Claude Platform, returned as `thinking` blocks on this model. One documented fix is to state plainly that Claude should write them, and the place for that instruction is the system prompt.